**Q: Some MCP clients send my server an elicitation capability with nothing inside it. I've been reading that as "supports every mode". Is that correct?**

No, an empty object means form mode only. The Model Context Protocol proposal SEP-1036 (2025-07-22), which added URL mode, set this rule for backwards compatibility. This declaration is equivalent to declaring support for `form` and nothing else:

```json
{
  "capabilities": {
    "elicitation": {}
  }
}
```

Form mode is the in-band elicitation that existed before the proposal, where a server requests structured data through the client. The empty object does not declare `url` mode, the out-of-band mode that directs users to an external URL. A client that supports both modes lists `"form": {}` and `"url": {}` inside `elicitation`. Because SEP-1036 is a historical record, verify this against the current MCP specification.